**I'm scripting the key cleanup for a self-hosted Claude Managed Agents restore. Which arguments do the `cma-server-admin` key commands have in common?**

`list-keys`, `revoke-key`, and `mint-key` all follow one shape. Run them from the top directory of the old release's archive. Pipe your API key in with `echo "$ANTHROPIC_API_KEY" |` and pair it with `-key-file -`. Aim at the server with `-base-url http://127.0.0.1:8400`, and give the environment's `env_...` ID to `-env`.

```bash
echo "$ANTHROPIC_API_KEY" | ./cma-server-admin list-keys \
  -base-url http://127.0.0.1:8400 -env env_01595EKxaaTTGwwY3kyXdtbs \
  -key-file - -all
```

On top of those shared arguments, the restore procedure adds `-all` to `list-keys` and `-key-id` to `revoke-key`, while `mint-key` runs with the shared arguments alone.